**`custom_tool_use_id`: marking calls that already have a result**

`custom_tool_use_id` on a `user.custom_tool_result` names the call that the result answers, so a Claude Managed Agents client with async tools can use it to record finished calls. The server can close a call early while your code runs on. Skip any call that has a result or whose thread has terminated, and look again before each step that can't be undone. For a subagent's call, a copy of the closing error result usually reaches the primary thread's stream, sometimes ahead of the call's own event. In Python:

```python
closed: set[str] = set()

def note_result(event) -> None:
    if event.type == "user.custom_tool_result":
        closed.add(event.custom_tool_use_id)
```